# Three browser actions, three kinds of answer

Testing a furniture store's checkout pages with Claude, a developer writes every browser action to return the same home-made dictionary with an `ok` flag.

The browser toolset class, in beta in the Python and TypeScript SDKs, has a specific signature for each action, called a member. The SDK builds the `tool_result` from what the member returns. In Anthropic's example driver, each member takes a `BetaToolsetCallContext` followed by its own input type, and the return types differ:

```python
def navigate(
    self, context: BetaToolsetCallContext, input: BetaBrowserNavigateInput
) -> BetaBrowserNavigateResult: ...

def screenshot(
    self, context: BetaToolsetCallContext, input: BetaBrowserScreenshotInput
) -> BetaScreenshotResult: ...

def left_click(
    self, context: BetaToolsetCallContext, input: BetaBrowserLeftClickInput
) -> None: ...
```

These Python methods belong on a subclass of `BetaAbstractBrowserToolset20260801`. `left_click` hands nothing back. All three inputs carry `tab_id`, which the driver passes to its backend, your own wrapper around a library such as Playwright.